Claude Code's settings hierarchy has five levels, from highest priority to lowest:

1. Managed settings, either server-managed (from the Claude Enterprise admin console) or endpoint-managed (deployed by IT), with enterprise-wide scope
2. Command-line arguments, for the session
3. `.claude/settings.local.json`, personal to a project
4. `.claude/settings.json`, shared for a project in Git
5. `~/.claude/settings.json`, global for the user

User and project settings cannot override what managed settings define.